A release manager named Tomasz wants a guarantee that Claude Code never pushes straight to the main branch. His first idea is to type "never push to main" into the team's instructions and move on.

Those instructions live in CLAUDE.md, the guidance file Claude reads at launch, and it is the wrong home for this rule. Claude would respect the line most of the time, and most of the time falls short for an action that dangerous. A line that must never be crossed belongs in a pre-tool-use hook, which is code that runs before Claude takes an action and is able to block it.

Before writing any rule, Tomasz now asks whether it is guidance or a hard line. Hard lines such as the push ban go into hooks. Softer conventions, such as using named exports, stay in CLAUDE.md.